Where does a person look for factories, charities, and landlords without buying a contact database? Oleg, who installs commercial lighting for all three kinds of customer, faces that problem. The industry table in the lead-finder skill, part of Anthropic's Small Business plugin, names sources for web research in each field:

| Industry | Where the list lives |
|---|---|
| Manufacturing | Supplier directories, trade show exhibitor lists, industry registries |
| Nonprofits | Grantmaker databases, state charity registries, foundation 990 filings |
| Property management | Property records, apartment association rosters, listing sites |

The skill uses web research when Apollo is not connected. For Oleg, a search for manufacturers could draw on trade show exhibitor lists, a search for nonprofits on state charity registries, and a search for property managers on apartment association rosters.